**"Which camera took this?" goes unanswered from the file**

A photographer sends a JPEG to Claude Sonnet 5.6 and asks for the camera details stored inside the file. The model can interpret what the picture shows, but the stored fields never arrive, so it has nothing to read them from. The same is true for any image passed to any Claude model. Claude vision neither receives nor parses image metadata.